A consultant handles two clients. For one she began drafting a complete study document last week and stopped partway; for the other she has nothing yet. She wants to know where the process will begin in each case.

In Full Protocol Mode (option 2), the clinical-trial-protocol-skill from anthropics/life-sciences runs Steps 0-5 sequentially until all are complete. The starting point depends on waypoints, the files in which the skill saves its progress. The skill tells Claude to check for existing waypoints and, if they are present, resume from the last completed step. If no waypoints exist, the workflow starts from Step 0, which collects the device or drug information. So the project with saved waypoints continues after its finished steps, and the new project begins at Step 0.